The Helm release name of a Claude Enterprise MCP tunnel stack install should keep the string `mcp-tunnel`, as `mcp-tunnel-3` does. When the release name lacks that string, the names of the Deployment, Secret and Job start with `<release-name>-mcp-tunnel`. The commands in the MCP tunnel documentation then don't find those Kubernetes resources, so include the string when you name a new release.